Which folders the Bash sandbox gets in a worktree session depends on where a relative added directory points. A path beside the launch folder yields that folder, rather than a folder beside the worktree. A path above the launch folder, such as `..`, leaves the sandbox and a `--bg` session with only the worktree on some starts. Claude Code 2.1.327 set this behavior for `--worktree` combined with a relative `--add-dir`.